**Q: The API disabled our Anthropic telemetry destination. How can I see that in Terraform, and how do I turn it back on?**

Read the `state` attribute of the `anthropic_telemetry_destination` data source in Anthropic's Terraform provider. It says whether the OpenTelemetry destination receives deliveries, through two nested attributes, `enabled` and `disabled`. Terraform does not change `state`. To enable a destination again after the API disables it, use the Console or the API. `terraform apply -replace` also gives an enabled destination, but it deletes the old one first, so export stops if the API refuses the new one.